**Q: I've used extended thinking for ages and always picked the token number by hand. What's the equivalent on Claude Haiku 5.5?**

The hand-picked number is gone on this model. Manual extended thinking, the style in which you set `budget_tokens`, returns an error on Claude Haiku 5.5. That's a breaking change from Claude Haiku 4.5, so take `budget_tokens` out of your Claude API requests. Its replacement is adaptive thinking, in which Claude Haiku 5.5 determines when and how much to think. Adaptive thinking is on by default, so it applies even when the request doesn't mention thinking. If you want influence over the balance of response quality against speed and cost, set the optional `effort` parameter. Thinking tokens count toward `max_tokens`, so leave room for them.